**Picking between a remaining-budget countdown and on-demand compaction**

*Designing a long-running agent. I want both `output_config.task_budget.remaining` and server summaries. Any conflict?*

Yes, and it lasts beyond one call. On the Claude API, `output_config.task_budget.remaining` cannot be used together with on-demand compaction (beta `compact-2026-09-04`). Sending it returns a 400 in two places: on the compaction request that asks for the summary, and on any request whose `messages` include the resulting `compaction` block. Because that block stays first in the history on every later request, the field has to be absent for the rest of the conversation once you start sending the block. Build the request code so that it omits the field on the compaction call and whenever a `compaction` block is present.